Hannah, a CTO at a small game studio, audits her team and gets a mixed picture. AI writes much of their code and many tests, but requirements still come out of long workshops, and a person reads every line before release. She wonders whether the studio counts as modern or behind.

Claude Academy's AI-native SDLC playbook doesn't ask for a yes-or-no verdict. It presents the traditional software development lifecycle (SDLC) and the AI-native SDLC, supported by Claude, as two ends of a spectrum, and it says most organizations sit somewhere between them. Hannah's mixed result is therefore typical. She can go through Plan, Design, Build, Test, Deploy and Maintain one at a time and mark which end each is closer to. Her Build stage leans AI-native, while Plan and Deploy lean traditional.